# Decision guide: is `cold-call-prep` the right next step?

The `cold-call-prep` skill belongs to the Law Student plugin in Anthropic's claude-for-legal repository. It predicts questions a professor may ask about an assigned case and drills you on them. What it tells Claude to do depends on where you stand.

**You haven't read the case.** Read it first. The skill says that it does not replace reading and can't help a student who skipped it, because its questions require text you've absorbed.

**You've read it but haven't briefed it.** The skill tells Claude to offer `/law-student:case-brief` before the prep begins, on the reasoning that a brief is a cold-call prep tool too.

**You want to be told the holding up front.** The skill will not state the case's holding without asking you for it first. It follows what it calls the drill-me pattern: "I ask, you answer."

**You get genuinely lost partway through the drill.** Claude is instructed to tell you to re-read the case: "This is a re-read, not a guess-your-way-through. Come back when you've read it again."

**Your weak spot is the subject, not just this case.** The skill tells Claude to follow the prep with `/law-student:socratic-drill [subject]`, the plugin's Socratic drilling skill, which takes a subject as its argument.

**The case's rule is one you should memorize.** Claude is told to offer to add that rule to your flashcard deck.